**Briefing: the Turo plugin in the Claude marketplace**

Turo has a plugin listing in the Claude marketplace on claude.com, at https://claude.com/marketplace/plugins/turo. The listing's one-line summary is "Search Turo car rentals," and it carries an "Add to Claude" button that opens in a new tab.

*What it covers.* The plugin lets a person search Turo's inventory of cars while working with Claude. Those cars come from hosts, whom the listing calls "a vibrant community of trusted hosts." The listing's own promise about range is that a user can find "any car you want, wherever you want it."

*How a search begins.* According to the listing, the user starts by describing their travel plans to Claude. It offers two sample trips to show the idea: someone who needs an SUV for Tahoe, and someone who wants a convertible for the coast. In each sample a type of vehicle is paired with a destination. The listing says that tailored recommendations come back in seconds, a speed claim that belongs to the listing itself.

*What it is made of.* Under its "Tools" heading, where a listing names the functions that the plugin gives Claude, the Turo page has a single entry: `search_vehicles`. That name matches the stated purpose of the plugin, which is searching for rental cars among those that Turo's hosts offer.